An organization that would rather pay a fixed fee for reserved Claude capacity than use pay-as-you-go pricing can choose provisioned throughput on Google Cloud. Rate is governed by another native mechanism: each model family and endpoint location has a limit on how many requests, input tokens and output tokens are allowed per minute. Those per-minute limits are the quotas for Claude models on Google Cloud.